How long should records of Claude requests be kept? A developer of a browser-based homework helper deletes them after 48 hours to keep things tidy. When usage spiked strangely three weeks ago, possibly because someone scripted the chat box, nothing remained to examine.

For Claude on Amazon Bedrock, including the `bedrock-runtime` endpoint that this app uses, Anthropic recommends logging activity on at least a 30-day rolling basis. A rolling basis means that the most recent 30 days are always on record. The recommendation has two purposes: understanding your own activity and investigating any potential misuse. A 48-hour window falls well short, while 30 days would have covered the spike.

Bedrock's invocation logging service captures the prompts and completions. Turning it on gives neither AWS nor Anthropic access to the content.